**Q: In a Claude Code terminal session with bypass permissions available, plan mode lets Claude edit files unprompted. Does that carry over to `-p` runs, the Agent SDK, or VS Code?**

It doesn't. Plan mode keeps its blocks wherever Claude Code runs without an interactive terminal. That includes non-interactive runs with `-p`, Agent SDK sessions, and conversations in the VS Code extension's chat panel.

On those surfaces, `--allow-dangerously-skip-permissions` makes `bypassPermissions` selectable later, while plan mode itself stays blocked as usual. If you do select `bypassPermissions`, most prompts and safety checks are disabled, so use it only in isolated environments such as containers or VMs.